Async tools change the order in which an agent's steps can happen, and that matters most when a tool does something risky, such as a deploy or a payment. On the Claude Messages API, Claude Opus 4.8 and newer models keep working after a call is answered with `status: "running"`. Claude may therefore call the risky tool before an approval or a check has passed. The application has to enforce that approval or check in its own code, without relying on how Claude reads a tool result.